Ravi's support console lets staff type follow-ups while the agent is still working. He capped the number of passes the agent may take. In one session a follow-up arrived just before the cap was hit, and afterwards the agent carried on working. Ravi wonders whether the limit was ignored or whether the follow-up was squeezed into the last request.

Neither happened. His console uses streaming input in the Claude Agent SDK, where messages are sent in mid-loop. If a message is still queued when a turn ends at the max-turns limit (`max_turns` in Python, `maxTurns` in TypeScript), it stays queued. Claude Code doesn't add it to that turn's last model call. It starts a new turn for the message, and the max-turns count starts over for that turn. The budget total behaves differently, since it keeps accumulating across messages.